Out of four platforms with Claude Managed Agents memory stores (beta, persistent memory for agents), three expect `agent-memory-2026-07-22` on memory store requests and one expects `managed-agents-2026-04-01`. A shared client library that picks beta headers per platform therefore needs just one special case. The three are the Claude API, Claude Platform on AWS and Claude Models on Google Cloud (Anthropic managed), and the special case is Amazon Bedrock.